# Design note: approval and visibility when Claude Duet pays with Shop Pay

Claude Duet (a research preview for Pro and Max plans in the US) can spend through Shop Pay, Shopify's wallet. Two limits shape how it does so: the user decides on each purchase, and Claude receives only part of the payment details.

## The user's decision sits inside the payment flow

A purchase runs in four stages, alternating between the user and Claude Duet.

1. The user states the need, for example "Order more shipping labels, same as last time."
2. Claude Duet locates the item and requests approval.
3. The user clicks "Review in Shop Pay" and approves the purchase.
4. Claude Duet pays using a one-time card scoped to the approved amount.

Payment comes last, after the approval. Claude Duet is designed to ask ahead of each purchase, which means it isn't meant to buy anything without checking first.

## Which payment details are shared

| Visible to Claude Duet | Not given to Claude |
|---|---|
| Card type | Full credit card number (PAN) |
| Last four digits of a card or bank account | Full bank account number |
| Nickname of a saved payment method | |
| Expiration date of a saved payment method | |
| Shipping addresses | |

Of a card or account number, Claude Duet sees the final four digits and no more.